`schedule.cron.timezone` is a read-only string in the `anthropic_beta_deployment` data source of the Anthropic Terraform provider. Its value is an IANA timezone identifier, for example "America/Los_Angeles" or "UTC". It is one of four attributes in the nested `cron` object that describes a deployment's recurring schedule, the others being `expression`, `last_run_at` and `upcoming_runs_at`.